Stock lookups at a hardware-store counter should come back without any deliberation, so the developer of a Claude Sonnet 5.5 assistant wants reasoning off.

On Claude Sonnet 5.5, `thinking: {type: "disabled"}` returns a 400. The Claude API's off setting for this model is:

```json
{
  "thinking": {"type": "between_tools"},
  "output_config": {"effort": "medium"}
}
```

Three conditions apply. Effort, set through `output_config.effort`, must be `high` or below. No other `thinking` field may be present. Effort cannot be changed per message. If the assistant cannot meet these, the alternative is to leave thinking on at a lower effort.

The setting does not travel. Sending `between_tools` to any model other than Claude Sonnet 5.5, or at `xhigh` or `max` effort, returns a 400, and in those cases the request should omit `thinking`.